At a wealth management firm, an operations lead is writing a short guide for colleagues who will have Claude check their spreadsheets for errors. One colleague asks what happens if the request is sent with no file named.

For the `debug-model` command in the financial-analysis plugin of Anthropic's anthropics/financial-services repository, the command file answers this in two sentences addressed to Claude: "If a file path is provided, use it. Otherwise ask the user for the model to review."

Her guide can therefore describe two routes. A colleague who has the location ready passes it as the command's argument, which the header hints as:

```
argument-hint: "[path to .xlsx model file]"
```

A colleague who leaves the path out should expect a question, because the command instructs Claude to ask which financial model to review. In both cases the user is the one who identifies the model to be audited.